# How to finish an ai-tool-handoff run

The `ai-tool-handoff` skill belongs to the corporate-legal plugin in Anthropic's claude-for-legal repository. Once Luminance or Kira has extracted clauses in bulk and the results have been checked, the skill closes out the work in four steps.

1. **Write the summary for the category.** Each document category gets an "AI Tool Handoff Summary". Start by naming the tool (Luminance or Kira), giving the number of documents processed and listing the clause types targeted for extraction. A QA section, covering how the output was checked, and a Results section follow.

2. **State what moved downstream.** The summary ends with two counts, one for diligence issues and one for the closing checklist:

```markdown
**→ [N] findings added to diligence issues**
**→ [N] consents added to closing checklist**
```

3. **File it with the privileged materials.** The summary is built from documents in the VDR, the deal's virtual data room, and those documents are privileged, confidential or both. Whatever privilege and confidentiality status they have carries over to the summary. The skill warns that "distribution beyond the privilege circle can waive privilege" and says to keep the summary with the matter's privileged files.

4. **Offer the next steps.** The skill directs Claude to close with the next-steps decision tree set out under `## Outputs` in CLAUDE.md, the plugin's practice profile. The tree's default branches number five: draft the X, escalate, get more facts, watch and wait, and something else. Claude is to tailor the options to the results of this run, because the defaults are only a place to begin and do not lock in the choices. In the skill's words, "The tree is the output; the lawyer picks."